Ended sessions, a lost seat and a changed role can all follow from one event in Claude for Government. The person keeps their account, and admin API keys they created aren't revoked, but their former organization's seat and role are gone. They arrive in another organization as a User unless its group mappings assign a role, and their seat depends on what that organization has available. The event is a move triggered by a routing rule, the instruction that places matching people in an organization.